# From app creation to first data: a Video SDK session with @zoom/rtms

This sequence traces Zoom Realtime Media Streams (RTMS) for a Video SDK session, in the order the work happens, based on the RTMS quickstart in the Zoom plugin for Claude.

**Stage 1: the app is built.** The developer creates a Video SDK App at marketplace.zoom.us and adds the events `session.rtms_started` and `session.rtms_stopped`. This app authenticates with its SDK Key and SDK Secret rather than with OAuth credentials.

**Stage 2: the server listens.** With the `@zoom/rtms` SDK, the handler filters for the three start events and ignores the rest.

```javascript
import rtms from "@zoom/rtms";

const RTMS_EVENTS = ["meeting.rtms_started", "webinar.rtms_started", "session.rtms_started"];

rtms.onWebhookEvent(({ event, payload }) => {
  if (!RTMS_EVENTS.includes(event)) return;

  const client = new rtms.Client();

  client.onAudioData((data, timestamp, metadata) => {
    console.log(`Audio from ${metadata.userName}`);
  });

  client.join(payload);
});
```

**Stage 3: RTMS starts.** The Video SDK client or the REST API starts RTMS for the session, and the matching event is `session.rtms_started`.

**Stage 4: the client joins.** The call `client.join(payload)` needs no special case for Video SDK, because the SDK takes `session_id` as transparently as `meeting_uuid`.

**Stage 5: data arrives.** Besides `onAudioData`, the client offers `onTranscriptData`, `onChatData` and `onScreenShareData`. All four receive `(data, timestamp, metadata)`.

**State of the protocol in March 2026.** A note of that date in the quickstart said that media socket keep-alive tolerance was about 65 seconds, that transcript handshakes supported `src_language` plus `enable_lid`, and that RTMS supported one selected participant camera stream at a time through `VIDEO_SINGLE_INDIVIDUAL_STREAM` and `VIDEO_SUBSCRIPTION_REQ`.